To get a first picture of how journals in a field treat AI, a scientist can have Claude name a few of them, link their policies and summarize each one. The wording to use is: "What are three journals in my field that have published AI policies? Link me to their policies, and give me an overview of what the policy is for each." This prompt comes from lesson 21 of Claude Academy's beta course AI Fluency for Scientists.